**Defensive security at Anthropic: the Detection Platform Engineering team**

Defensive cybersecurity means detecting threats and responding to potential breaches, as opposed to probing systems for vulnerabilities. At Anthropic this is the focus of the Detection Platform Engineering team, whose technical lead is Jackie Bow. The team monitors systems for suspicious activity, triages security alerts, and investigates anomalies before they turn into incidents.

The work affects what Anthropic releases. In its article on how its cybersecurity team built a threat detection platform with Claude Code, Anthropic says that its Responsible Scaling Policy ties product releases directly to security commitments. Bow's team therefore helps determine what the company can safely ship.

The team faced a workload problem familiar to security leaders. In Anthropic's description, an alert sends an analyst jumping between five or six tools, each with its own query language and mental model. For most teams, a simple investigation takes hours and a complex one can stretch across days. When Bow's team asked what was draining its energy, it found three answers:

1. Alert triage could eat up hours before analysts could determine whether a threat was real.
2. Manual correlation across disconnected systems slowed everything down.
3. Constant context-switching between query languages and interfaces created cognitive overhead that compounded through the day.

Attention is also a limit. "There's only so many alerts a human can look at in a day before they start to drop off in how detailed they're going into it," Bow said. As the company grows, its attack surface and the demands on the security team grow too, and Bow concluded: "We can't scale to meet the needs of Anthropic without augmenting with something like Claude." She calls the present "the golden age of the security engineer," because she can finally build the tools she always wished she had.